**Data for this session versus memory for the next**

Moving files and remembering things are handled separately on a self-hosted Claude Managed Agents server. To hand a session its inputs or collect what it produced, use either the Files API or the working directory of its sandbox. To let an agent keep memory from one session to another on workers that you operate yourself, give those workers a writable directory at `/mnt/memory`.